**Everything matches the tunnel's page, so what now?**

You compared your install's values with the tunnel's page in claude.ai and found nothing to correct, yet MCP tunnel setup in Claude Enterprise failed. The next step depends on the error. If both the ID and the domain match, and the log said `Each tunnel has its own domain`, setup stored a wrong tunnel domain or ID that has to be corrected. If the ID matches and the log showed 404 `Tunnel not found`, the setup token belongs to another tunnel, so run setup with a new one.